Running the beta Claude Platform on AWS client in a process where no AWS region is configured normally ends in an error, because the client has no default to fall back on. It wants the region to construct the base URL and to compute SigV4 signatures (AWS's request-signing scheme). The requirement disappears when two conditions hold together. The client must authenticate with an API key, and its base URL must come from the environment variable `ANTHROPIC_AWS_BASE_URL`.